**Clearing the remembered MCP tunnel domain on Helm or Docker Compose**

Correcting a domain or ID on a Claude Enterprise MCP tunnel with a setup-issued server certificate means deleting the domain that setup saved and running setup straight after (research preview tunnels: release 3.0.0 onward). Docker Compose keeps the value in a file, which you delete on the first host from the deployment directory with `sudo rm data/tunnel-domain`. Helm keeps it in the `mcp-tunnel` Secret, and deleting it there blocks new pods from starting until setup passes. With the default install name, this patch drops the `tunnel-domain` key:

```bash
kubectl -n mcp-tunnel patch secret mcp-tunnel -p '{"data":{"tunnel-domain":null}}'
```